`pause_turn` is a Claude API `stop_reason` meaning that a server-side tool hit its iteration limit. A manual tool loop written in Python handles it by appending the paused response's content to `messages` as an assistant turn and re-sending the request. No `tool_result` is added for a paused turn; the loop goes straight to the next request.

```python
if response.stop_reason == "pause_turn":
    messages.append({"role": "assistant", "content": response.content})
    continue
```